**Handoff memo: the shared client module and our move to `anthropic` Python SDK 1.x**

You are taking over the module that builds SDK clients for our services, which still run on 0.x. I have read it against the 1.x changes without editing anything. These are the open items.

**Bedrock constructors.** The module calls `AnthropicBedrock(` in one factory and `AsyncAnthropicBedrock(` in another. Either may be relying on the old 0.x region fallback, so find out where each gets its region before upgrading.

**Header maps.** The module passes this dict as `default_headers`:

```python
headers = {"X-Team": "search", "x-team": "ranking", "X-Build": b"412"}
```

It shows both things to check for in 1.x: the same header name in two casings, and a `bytes` value. Apply the same check to every `extra_headers` argument and to `ANTHROPIC_CUSTOM_HEADERS` wherever it is set.

**Raw request bodies.** One helper calls `client.post` with `body=payload.encode()`. Raw bytes passed as `body=` need review, and that applies equally to `client.get`, `put`, `patch` and `delete`, and to `b"..."` literals or bytes variables.

**Imports from the SDK.** The module imports `ProxiesTypes` from `anthropic` and `AsyncTransport` from `anthropic._types`. Both are among the renamed or removed exports. The others are `BetaBase64PDFBlockParam`, `READ_MAX_BYTES`, `Transport` from `anthropic`, and `ProxiesDict` from `anthropic._types`.

**`httpx` usage.** SDK 1.x uses `httpx2`, the maintained fork of `httpx`. Two files contain `import httpx` or `from httpx`. The first hands an `httpx` object to the SDK, which puts it in scope. The second only polls our inventory service and should stay as it is.